Priya maintains a logistics dashboard and keeps three terminals open, each running Claude Code on a different part of a problem. She spends her afternoon copying conclusions from one window into another and deciding who does what next.

Claude Code's agent teams are built to coordinate several Claude Code instances working together. One session becomes the team lead, which coordinates the work, assigns tasks and synthesizes the results. The other instances, called teammates, work independently, each in its own context window, and communicate directly with each other. Priya is not limited to talking to the lead: she can message any teammate directly.

The feature is experimental and disabled by default. She turns it on by setting `CLAUDE_CODE_EXPERIMENTAL_AGENT_TEAMS=1` in her environment or in settings.json, then describes the task and the teammates she wants in an interactive session.